**I left a comment on a button in Claude Design and Claude ignored it. Am I using comments wrong?**

You may have run into a known intermittent issue in which comments disappear before Claude reads them. The workaround is to paste the same feedback straight into the chat. Normally, an inline comment works by clicking a specific part of the canvas and requesting a targeted change, such as "Make this button padding larger." That is faster than describing the location in chat.